A game developer, Fatima, has a subagent that scans asset folders for broken references. The main agent sits idle while the scan runs, and on big projects the scan keeps going longer than she wants.

`AgentDefinition` in the Python Agent SDK has optional fields for both problems. `background` runs the agent as a non-blocking background task when invoked, and `maxTurns` sets the maximum number of agentic turns before the agent stops.

```python
from claude_agent_sdk import AgentDefinition

scanner = AgentDefinition(
    description="Scans asset folders for broken references",
    prompt="Report every broken asset reference you find.",
    background=True,
    maxTurns=20,
    initialPrompt="Scan the assets directory.",
)
```

The third field, `initialPrompt`, serves a different case. It is auto-submitted as the first user turn when this agent runs as the main thread agent, which gives the scanner an opening instruction in that role.